Pilots at a gliding club file free-text flight remarks, and a volunteer developer wants each remark sorted into "weather", "equipment" or "other". The club treasurer has asked for something quick that costs little, and another member suggested "the latest haiku."

On Claude Platform, both requests lead to Claude Haiku 5.5, model ID `claude-haiku-5-5`. The words "fast" and "cheap" resolve to it, and so do "haiku", "haiku 5.5" and attribute phrasings like "newest haiku" or "latest haiku".

Claude Haiku 5.5 suits the job because it is the fast, low-cost model for high-volume, latency-sensitive work such as classification, routing and extraction. It costs $0.10 per million input tokens and $0.50 per million output tokens when the prompt is 100K tokens or fewer, and $0.50 / $2.50 above that size. The developer copies the ID exactly, since an incorrect model ID causes an API error.